A chess-coaching site shows a small lightning badge on replies that were served quickly. The developer currently assumes that asking for quick service means getting it, even when a backup model answers a question that Claude declined.

The Claude API response reports the answer directly: read `usage.speed` to learn which speed ran. This is more reliable than the request's own `speed: "fast"` (fast mode), because a fallback attempt on another model may run at standard speed.

Streaming has a limit. In a stream, `usage.speed` holds on to the value from the first event. If a fallback model takes over later in that stream, no field reveals its speed. For non-streamed replies, the site can base the badge on `usage.speed`. For streamed replies where a fallback model stepped in later, the value doesn't describe that model's speed, so the badge shouldn't claim it does.